Order matters when a Claude Managed Agents session with async tools has hit its spending limit and holds scripts that were paused over a large amount of unread output. Raise or remove the budget first, and answer any call that waits on you afterward. The deadline is the moment any open call on that thread gets a result. This follows from a session budget cap rule in the Managed Agents beta: the server ends such scripts as soon as the thread has no call running or waiting on you.